**At least 10 new inputs for an equivalence check**

Ten is the minimum number of new inputs that must be left after every input the legacy system refuses has been removed. None of them may have been used during development. They come from edge cases that the rules or deltas mention, extended with empty values, huge values, unusual ordering and boundary values such as zero, the largest size, and one on either side of a threshold. Claude invents them for the fresh-input check of `modernize-verify`, the Code Modernization plugin command that re-checks modernized code against the legacy.